**Scripting the workspace list for an AWS KMS policy**

A script that assembles the allowed-workspace list for an AWS KMS key policy, on a key used for Anthropic CMEK (customer-managed encryption key), needs each workspace's compartment ID without anyone opening the Claude Console. It can fetch the ID over the API, one workspace at a time, and insert the result in place of `<COMPARTMENT_UUID>` in the policy. The call to make is the Get Workspace endpoint, and the response field to read is `compartment_id`.